Three weeks ago, a platform engineer mentioned to Claude that the staging database was being retired. Hundreds of messages later, Claude no longer seems to account for it, even though the remark is still there when she scrolls up.

She is working in a Claude Code project, available in public beta on Pro, Max, Ultra, Team, and Enterprise plans, where one long conversation coordinates a thread per task. That conversation doesn't work from its full history. It draws on recent messages, recent threads, and project memory. Anything Claude should remember, such as the retired database, belongs in project memory.

Threads handle their context separately: they compact automatically, so she doesn't have to trigger it. A single thread can still outgrow its context, and when that happens it shows "Claude ran out of context on this turn".